**Compaction is enabled on my Claude API requests in Go. How can my code tell whether a given response contains a compaction block?**

Inspect the content blocks. With the compaction beta (`compact-2026-01-12`) in the Anthropic Go SDK, the response from `client.Beta.Messages.New` represents such a block as `anthropic.BetaCompactionBlock`. Range over `resp.Content`, call `AsAny()` on each block to get its concrete variant, and type-assert it:

```go
for _, block := range resp.Content {
    if _, ok := block.AsAny().(anthropic.BetaCompactionBlock); ok {
        fmt.Println("compaction block")
    }
}
```

When `ok` is true, you have found one. The snippet discards the value with `_` and prints a fixed string on purpose, because the block's summary can hold secrets and should not be shown or logged.